**`src/app.ts` and `src/sentry.ts` in Sentry autofix**

`src/app.ts` is the webhook route of the Sentry autofix quickstart for Claude Managed Agents, the server-side entry point for deliveries from Sentry. It checks the signature on a delivery, filters deliveries, and responds with HTTP status 202. A second file, `src/sentry.ts`, handles the webhook signature and the parsing of the payload.

```
src/app.ts      The webhook route: signature check, filtering, 202
src/sentry.ts   Webhook signature and payload parsing
```